A speechwriter for a manufacturers' trade association needs to understand why the outlook for her members' sector has shifted. A column of figures would not help her much; she needs the reasoning in prose, and she wants it to rest on published research. With the Oxford Economics MCP connector added to Claude, the relevant tool is EconomicAnalysis. It provides narrative answers grounded in Oxford Economics reports and research, which matches a question that asks for an explanation. The connector is a plugin in the Claude marketplace and includes a second tool, EconomicData, which returns numerical data and forecasts. For the written account behind her speech, EconomicAnalysis is the one that fits, since its answers come as narrative drawn from what Oxford Economics has reported and researched.